**`brew install mcp-publisher`**

`brew install mcp-publisher` installs `mcp-publisher`, the official CLI for publishing Model Context Protocol (MCP) servers to the MCP Registry, using the Homebrew package manager:

```bash
brew install mcp-publisher
```

It is the alternative to downloading a pre-built binary. Once it finishes, `mcp-publisher --help` confirms that the tool is correctly installed. Note that the MCP Registry is in preview and may see breaking changes or data resets before general availability.